`description` is the required frontmatter field in `SKILL.md` that summarizes an Agent Skill, a package of instructions and resources that extends Claude. The text cannot be empty, cannot exceed 1,024 characters, and cannot include XML tags. Its content has two mandatory parts: what the Skill does, and when Claude should use it. In the custom `pdf-processing` Skill below, the first sentence covers the capabilities and the second covers the occasions for use.

```yaml
description: Extract text and tables from PDF files, fill forms, merge documents. Use when working with PDF files or when the user mentions PDFs, forms, or document extraction.
```